The `ANTHROPIC_API_KEY` environment variable is one of the two usual places where a Claude API integration finds its key, and a secrets manager entry is the other. Replacing a legacy workspace key normally means writing the new personal or service account key into whichever of them the integration reads. The Python SDK picks up the variable when the client is built with no key argument:

```python
client = Anthropic()  # reads ANTHROPIC_API_KEY
```

A new key scoped to the organization also requires the `anthropic-workspace-id` header on Claude API requests.